**Where Claude can launch a code review by itself**

Sessions on Bedrock, Vertex AI or Foundry, sessions that go through the Claude apps gateway, and sessions with telemetry or non-essential traffic disabled were all added to the setups in which Claude can begin a review without the user starting it. The command involved is `/code-review`, and the change was made in Claude Code 2.1.246.